**How the SDK tool runner treats `schema_enforcement_failed`**

The tool runner, the Claude Python and TypeScript SDK helper that runs Claude's tool calls, holds back when a response from a model later than Claude 5.5 stops with `schema_enforcement_failed`. Tool calls that stay in that response aren't run, though some exceptions exist. If the runner has an output format, it can raise the error that `client.messages.parse()` raises: `pydantic.ValidationError` in Python or `AnthropicError` in TypeScript.